On-demand reading with the Claude API memory tool takes two tool calls in a typical customer service exchange with a Claude 4 or later model. The first call views `/memories` and reveals two XML files, `customer_service_guidelines.xml` and `refund_policies.xml`. The second call views the relevant one, `customer_service_guidelines.xml`. Claude then draws on the guidance stored there, which says to address customers by first name and use empathetic language, to help write the ticket response.